**Q: We have a task that passes through both agents in a handoff. That chain counts as covered, right?**

Not on that basis alone. For every chain of two or more agents, Anthropic's single-agent-loop-kit skill has Claude open the tasks and check what they grade. They must grade the end of the chain: the change in the systems, such as the action log or the record written, or for a read-only chain the fact the customer needed. They must also grade each fact that had to survive a handoff, meaning the id, date or amount one agent found and the next needed, named from a production trace. A task checking only wording or only the first agent's part does not cover the chain. A task failing today doesn't either, until what it fails on is written down.